Running `ant auth logout` on a profile removes its stored credentials but leaves the profile, with its organization and workspace, in place. If that profile also has no federation settings, the latest Claude Platform `ant` CLI fails API requests that explicitly select it by flag, unless a key or token is piped to the command. The flag involved is `--profile`, as in `ant --profile other-ws models list`.